The simulated `cancel_order` function in the Claude Cookbook customer service agent recipe (published April 3, 2024; Python `anthropic` SDK; model set to `claude-opus-5-5`) returns only a boolean:

```python
def cancel_order(order_id):
    # Simulated order cancellation
    if order_id in ["O1", "O2"]:
        return True
    else:
        return False
```

For order O1, the sample run printed the tool result as `true`. Claude received that bare value and wrote the customer-facing wording itself, replying in natural language that order O1 had been successfully cancelled.